**Test accounts left in a report despite the Skill's instruction**

Mentioning a rule in `SKILL.md` does not always mean that it gets applied. In Anthropic's example, a Claude instance using an Agent Skill wrote the query for a regional sales report but forgot to filter out test accounts, although the Skill contained that rule. The developer asked the authoring instance whether the rule was prominent enough. Possible remedies are restructuring the workflow section, reorganizing the content so that the rule stands out more, or changing "always filter" to the stronger phrase "MUST filter".